Reporting only the tabs that changed is not enough when describing a browser to the Claude API's beta Messages endpoint (POST `/v1/messages`): after a browser toolset member call, all open tabs have to be listed, up to 100 of them. One entry, no more and no fewer, is marked `active: true` whenever the list is non-empty, and an empty list is also valid. This complete inventory is the `tabs` field of the `browser_state` block, an array of `BetaBrowserStateTabEntry` items.